**Is there a dedicated error block type in Claude tool use, or some separate message for failures?**

No. A failure travels in the same `tool_result` block that carries a success: same `type`, same `tool_use_id` pointing at the `id` of Claude's `tool_use` request. Put the error message in `content` and add `is_error: true`, which is the only difference. In Python, inside an `except Exception as exc:` clause where `block` is the `tool_use` block:

```python
tool_results.append(
    {
        "type": "tool_result",
        "tool_use_id": block.id,
        "content": str(exc),
        "is_error": True,
    }
)
```

Claude receives both the flag and the text. In Anthropic's calendar example on `claude-opus-5-6`, the error "Too many attendees (max 10)" is expected to produce a reply offering to split the meeting into two sessions or to prioritize 10 people.